**Replacing or extending the built-in auto mode rules in Claude Code**

Someone who wants Claude Code's auto mode to use their own deny lists in place of the built-in rules needs the `--settings` option or managed settings. User settings stopped doing that job in Claude Code 2.1.359 (January 5, 2027). From that version, lists placed in user settings were combined with the built-in rules, which stayed in effect. The two lists that this change covered are named `hard_deny` and `soft_deny`.